Every quarter, the finance and operations director at a regional museum checked by hand whether any of her software vendors had brought in new third parties. She wanted a better way to keep up with Claude's.

Anthropic uses a published list of sub-processors, which are vendors for cloud hosting, support, billing and similar services. Changes are posted to the Anthropic Trust Center, and Anthropic gives advance notice of new sub-processors under its Data Processing Addendum. Instead of relying on a calendar reminder, she can subscribe to the Trust Center news feed and follow changes there. For the current picture she can read the published sub-processor list, and for the notice commitment she can read the Data Processing Addendum.